Whether to accept lower-confidence sources in an AI regulation gap analysis is left to a lawyer. So when a query to Westlaw, EUR-Lex, a regulator site or the firm's platform comes back thin or empty, Claude is instructed to say what it found, halt, and ask rather than quietly drawing on the web or model knowledge. The choices it presents are a wider search query, another research tool, a web search whose results carry the tag `[web search — verify]`, or marking the point unverified and stopping. This is the "no silent supplement" rule of `reg-gap-analysis`, a skill in Anthropic's claude-for-legal AI Governance plugin.